# Case study: two obstacles between a team and Claude Mythos on Bedrock

An engineering team had a service on Amazon Bedrock's `bedrock-runtime` endpoint calling `eu.anthropic.claude-opus-5-5`, the inference profile for Claude Opus 5.5 with the `eu` prefix. A team member proposed trying Claude Mythos 5.1 by editing only the base model ID. A review of the proposal found two separate problems.

**Who may use the model.** Claude Mythos 5.1 (`anthropic.claude-mythos-5-1`) and Claude Mythos 5.2 (`anthropic.claude-mythos-5-2`) both have limited availability. Only organizations verified through Anthropic's verification programs, such as the Cyber Verification Program, can use them. A correct model string does nothing for an organization that hasn't been verified.

**Which prefixes the model takes.** The prefix tells AWS where to route a request through cross-region inference (CRIS) and has an effect on pricing, and models differ in which prefixes they accept. Anthropic's table lists Claude Mythos 5.1 with `global` and `us` only, so it has no `eu` combination. Claude Mythos 5.2 is listed with `global`, `us` and `eu`.

That left a verified team two options:

- Keep the prefix and call `eu.anthropic.claude-mythos-5-2`.
- Keep Claude Mythos 5.1 and move to `global` or `us`, after checking what the new prefix means for routing and price.

The reviewer recorded the other models that would break the same one-line edit. Besides Mythos 5.1, `eu` is not listed for Claude Opus 5.6, Sonnet 5.6, Fable 5.1, Fable 5 or the deprecated Opus 4.1. Every other model in the table has it, including Claude Fable 5.2 and Claude Sonnet 5.5.